**The PostHog Connector for Claude: An Overview**

PostHog is one of the connectors listed on the Claude marketplace at claude.com. Its listing carries an "Add to Claude" option and the summary line "Query, analyze, and manage your PostHog insights". The connector links Claude to PostHog so that a user can work with product data through natural conversation.

The listing describes three kinds of work. The first is analysis. Users can query their analytics in either of two ways, by using HogQL or by asking in natural language. Results include inline charts, which the listing says let a user visualize trends without leaving the conversation.

Managing and monitoring make up the second kind. According to the listing, a user can:

- build and manage dashboards and insights
- control feature flags
- run and monitor experiments
- create and analyze surveys
- track errors
- explore logs
- monitor LLM costs

The third kind is orientation, meaning finding out what exists in PostHog. The listing says users can browse event and property definitions in order to understand their data model. They can also search across all PostHog entities and look up PostHog docs, which the listing presents as a way to get "instant context".

All three kinds of work take place in a conversation with Claude, and all of these capabilities are claims made in the connector's marketplace listing.